Lena, a mobile developer, sent a task to the cloud from her terminal and asked Claude Code to review this morning's work. Claude can't find it, though the commits are right there on her laptop.

Her commits were never pushed. When you start a Claude Code cloud session from the terminal, the cloud VM clones the GitHub remote of the current directory at the current branch. It doesn't copy the local checkout, so uncommitted changes and unpushed commits stay behind. Lena should run `git status`, commit and push, and then start the session with `claude --cloud` and a task description.

There is an exception. If a repository has no git remote, or the Claude GitHub App isn't installed on it, Claude Code uploads the local repository instead of cloning.